One import supplies the types for a non-beta tool-use exchange with Claude in C#. Such an exchange needs request parameters (`MessageCreateParams`), a `Model`, user and assistant turns (`UserMessageParam`, `AssistantMessageParam`), tool definitions (the `Tool*` classes), response content (`ContentBlock`, `TextBlock`, `ToolUseBlock`) and tool results (`ToolResultBlockParam`). `Speed` is available alongside them. Anthropic's official C# SDK for the Claude API gathers all of these non-beta types in `Anthropic.Models.Messages`.

```csharp
using Anthropic;
using Anthropic.Models.Messages; // types for client.Messages.*
```